A developer building a language-tutoring app has students who chat with Claude for hours. She wrote a background job that counts tokens, decides when the history is too long, and fires a separate request to shorten it. The job is fragile, and she wants the shortening to happen by itself.

Threshold compaction, a beta feature of Claude Platform, does that. Compaction means summarizing older context so a conversation can keep going, and threshold compaction is its automatic form. She sets a token threshold on the ordinary requests her app already sends. Once the conversation reaches that threshold, the API writes the summary partway through the request.

In the Messages API she opts in with the beta header `compact-2026-01-12` and this edit, which triggers at 150,000 input tokens by default:

```python
context_management={"edits": [{"type": "compact_20260112"}]}
```